A skill in the Claude for Manufacturing plugin (anthropics/claude-plugins-official) can be handed a payload in an older shape. It copes by reading the fields it knows and handling the others as absent, according to each field's declared missing behavior: it blocks and names the field if Required, proceeds and states the limit if Degrades, and needs no comment if Optional. The marker that tracks shape is the `contract_version` integer on every handoff contract, which goes up for a change of shape but not for a change of values.